**JSON outputs and strict tool use on Claude Opus 5.6 and Claude Sonnet 5.6**

Whether an app relies on JSON outputs or on strict tool use, the same limit holds when it runs on Claude Opus 5.6 or Claude Sonnet 5.6: a response is no longer guaranteed to match the schema the developer provided. An app using only one of the two is still affected. Anthropic named both features on Dec 21, 2026, when its changelog described the breaking change known as Structured Outputs v2.